**Changing the role of a service account that is already in a workspace**

Suppose a service account holds an explicit membership as `workspace_user` and should become `workspace_admin`. Sending the add request again with the new role does this, because the supplied `workspace_role` overwrites the existing one for an explicit member:

```json
{
  "workspace_id": "workspace_id",
  "workspace_role": "workspace_admin"
}
```

That body goes to `POST /v1/organizations/service_accounts/{service_account_id}/workspaces`, the Claude API's beta Add Workspace To Service Account method. The overwrite also means that repeating the call with a different role changes what the account already had.